# Pre-launch checklist for a TypeScript Managed Agents integration

Work through these items before shipping code that uses Claude Managed Agents through the `client.beta` methods of `@anthropic-ai/sdk`.

**1. Are agents and environments kept in version-controlled files?** The recommended route is to define them as files and sync them with `ant apply` from the `ant` CLI. In-code creation should remain only where programmatic provisioning is really required.

**2. Does every enabled web tool have a reason?** Inspect the `configs` array of the `agent_toolset_20260401` entry in the agent's `tools`. An entry such as `{ name: "web_search", enabled: true }` or `{ name: "web_fetch", enabled: true }` is right only if the job as described needs the web. An agent with a general-purpose or open-ended brief leaves both disabled.

**3. Who answers a paused tool call?** With `permission_policy: { type: "auto" }`, a call may stop until your event-stream loop responds to the approval. Confirm that unattended runs respond `deny`. Reject any loop that sends `allow` for all paused calls.

**4. Do logged trace links use the right workspace?** A session's trace address combines a workspace segment with the session ID:

```typescript
console.log(`Trace: https://platform.claude.com/workspaces/default/agents/sessions/${session.id}`);
```

The word `default` is correct when the API key belongs to the Default workspace. A key from any other workspace needs that workspace's ID in its place.

**5. Was each SDK name verified?** A class, method, namespace or field name derived from a cURL request or from another language's SDK is a guess. Check such names against the TypeScript SDK repository or the relevant docs page.